The privilege-log-review skill in Anthropic's claude-for-legal litigation-legal plugin holds that "Pinpoint cites must support the whole proposition." A pinpoint cite is a citation to a specific passage of a rule or case. Where a single rule or case is cited for a proposition with several parts, Claude is told to verify that the pinpoint covers every element. If it covers only one, the cite is split or the proposition is narrowed. The skill's reason is that a partly supported privilege position gets rejected once opposing counsel notices the gap.